"It was the contract with the caterer, sometime last spring, and I have no idea what I called it." Tomasz, who plans weddings, has scrolled through his cloud folders for ten minutes and tried three guesses at the title without luck.

His files are kept in Google Drive, and the Google Drive listing in the Claude marketplace addresses this problem. According to that listing, once Google Drive is connected to Claude, Claude can find specific documents even when the user doesn't remember the exact name. Searching through documents is one of the connection's stated abilities, and `search_files` is among its tools.

Tomasz adds the connection with the "Add to Claude" link at claude.com/marketplace/plugins/google-drive, then asks Claude to look for the catering contract without supplying its precise title.